Whether a validating or transforming component runs in-process, as a sidecar, or as a remote service, the aim is for it to be discovered and invoked the same way: through the JSON-RPC patterns that the Model Context Protocol (MCP) already uses. That design goal belongs to interceptors, the new MCP primitive planned in the Interceptors Working Group charter dated 2026-04-21. Demonstrated interoperability across those three deployment models is one of the group's success criteria.